**Async hooks have no decision control**

Async hooks in Claude Code are command hooks configured with `"async": true` so that they run in the background. They can't block Claude or control its behavior. Response fields like `decision`, `permissionDecision`, and `continue` have no effect when an async hook returns them, since the action those fields would have governed has already completed.